# Worked example: choosing timeout values for a Claude apps gateway

A platform team runs a Claude apps gateway, the service that passes Claude Code requests to an upstream provider. The gateway is newer than v2.1.229, and its upstream is not `provider: anthropic`. The team measured these illustrative worst cases:

| Measurement | Longest seen |
| - | - |
| Upstream returns response headers | 30 s |
| Wait in the gateway for a free slot | 10 s |
| Wait on a down upstream before failover | 15 s |
| Non-streaming request | 120 s |

**`API_TIMEOUT_MS`.** For this kind of upstream, the value sits more than 20 seconds above the header time, so above 50 seconds. The slot wait and the failover wait come on top, which gives more than 75 seconds. The value must also exceed the longest non-streaming request, so it ends up above 120 seconds. With a `provider: anthropic` upstream, or on a gateway older than v2.1.229, the starting figure would instead be the longest time to the upstream's first event.

**First-byte deadline.** The team also wants unanswered streams retried sooner than the default, where the first attempt can wait 5 to 6 minutes for headers. `CLAUDE_STREAM_FIRST_BYTE_TIMEOUT_MS` bounds that wait on machines running Claude Code v2.1.307 or later. A deadline under the gateway's longest time to first byte can make Claude Code abort and re-send healthy requests, so the team picks 90 seconds, written as a positive whole number of milliseconds:

```bash
export CLAUDE_STREAM_FIRST_BYTE_TIMEOUT_MS=90000
```

The same variable can go in a gateway policy's `env` block. With the deadline in use, the team also keeps `API_TIMEOUT_MS` well above the body idle timeout.

**Check.** One developer runs Claude Code with debug logging, and a search for `[first-byte] no response headers` confirms when the deadline fires.